**Deleting, updating and creating Zoom Phone auto receptionists**

Removing a non-primary auto receptionist from Zoom Phone is done with `DELETE /phone/auto_receptionists/{autoReceptionistId}`, the operation named `deleteAutoReceptionist`. PATCH on that path updates one (`updateAutoReceptionist`), and GET retrieves it (`getAutoReceptionistDetail`). Creation and listing use the shorter path `/phone/auto_receptionists`, with POST for `addAutoReceptionist` and GET for `listAutoReceptionists`. All five belong to the Auto Receptionists tag of the Zoom Phone API.